**`streamResponse.stream()` in a synchronous Claude call**

`streamResponse.stream()` exposes the chunks of a Claude response on a synchronous client of the Anthropic Java SDK. Each chunk can be handled the moment it arrives, with no wait for the full response. Open the `StreamResponse` in a try-with-resources statement and iterate with `forEach`. A statement written after `forEach` executes when the chunks have run out. Here `client` is an `AnthropicClient` and `params` is a `MessageCreateParams`.

```java
try (StreamResponse<RawMessageStreamEvent> streamResponse = client.messages().createStreaming(params)) {
    streamResponse.stream().forEach(chunk -> {
        IO.println(chunk);
    });
    IO.println("No more chunks!");
}
```

The example is written for JDK 25; on earlier versions, replace `IO.println` with `System.out.println`.